`set_identity` is the `edgartools` function that the `edgartools-sec-data` skill, part of the Research Desk workshop in anthropics/cwc-workshops, tells the agent to call before anything else, in every session. The skill's reason is that the SEC requires a contact identity on automated requests. Exporting the `EDGAR_IDENTITY` environment variable before running Python is an equivalent way to set it.

```python
from edgar import set_identity
set_identity("Research Desk workshop attendee@example.com")  # use the EDGAR_IDENTITY value you were given
```